To give Claude in Claude Tag access to an issue tracker, an admin can choose among three connection guides: one for Asana, one for Linear, and one shared by Jira and Confluence. Someone looking for separate Confluence instructions will find them in the combined Connect Jira and Confluence guide. Whichever tracker is chosen, the credential should belong to an account dedicated to Claude, because members of channels where the connector applies can use it through Claude.